**On an old Claude Code install, from before v2.1.235, I keep getting "Login expired · Please run /login", and logging in changes nothing. Doesn't that message always mean an expired login?**

Not on those versions. Before v2.1.235, Claude Code also used `Login expired · Please run /login` for a held account, meaning a Claude account that has been suspended. The recovery steps for an expired login can't clear a hold, so a suspension is one possible explanation for what you're seeing.

From v2.1.235, Claude Code reports the situation separately with a message starting `Your account is on hold`, which links to https://claude.ai/restricted for viewing the details or appealing. If the account is held, you can work through another unaffected account or API key while the hold is resolved.